Siobhan is testing a new way of supplying AWS credentials to Claude Code. Each time she changes them she restarts the session, because she wants the next request to look them up afresh rather than reuse what was found earlier.

Claude Code keeps an in-process cache of the credentials it resolves from the AWS default credential provider chain. Setting `CLAUDE_CODE_SKIP_AWS_CRED_CACHE` to `1` turns that cache off, so Claude Code resolves the chain on every API request.

```bash
export CLAUDE_CODE_SKIP_AWS_CRED_CACHE=1
claude
```

The change has a consequence for single sign-on: with the cache off, an SSO-backed profile requests credentials from IAM Identity Center on every request. Siobhan sets the variable in her shell, where it lasts for that terminal session, rather than in a settings file, where it would apply every time `claude` runs.